**Exercise: which of these Claude API workloads can a message thread speed up?**

On the Claude API, a message thread lets calls after the first in a conversation upload only their new messages. For each workload, predict whether a thread would lower time to first token (TTFT, the wait before output starts, as the client sees it).

1. A labeling service sends one request per product description.
2. A tutoring app writes a fresh message list from its database on every turn, reordering earlier turns.
3. A coding agent appends large tool results across dozens of quick calls from a site with a slow uplink.
4. A support chat appends faithfully, but customers often leave for longer than a thread lasts.
5. A trivia bot appends faithfully and replies come quickly, but its whole conversation stays short.

**Answers**

1. No. A thread affects only the second and later calls of a conversation, and this task has one call. The same holds for any wait measured on a task's first call.
2. No. Threads suit one growing, append-only history; code that rebuilds history gains nothing.
3. A good candidate. It has many calls, an append-only history, short gaps and heavy content to leave out. Large payloads, a long accumulated prompt and a slow uplink all count as heavy. It still has to be measured.
4. A poor fit. Gaps between calls must be shorter than the thread's lifetime, and a user's pause counts toward the gap, as does time spent running tools.
5. Probably unmeasurable. With short prompts there is little upload to remove, and the expected result is "can't tell".